One support listing describes citations on all seven platforms that offer the feature: Messages API, status Available, all models. Citations return the document passages that support Claude's claims. The seven platforms are:

- Claude API
- Amazon Bedrock
- Amazon Bedrock (bedrock-runtime)
- Claude Platform on AWS
- Claude Models on Google Cloud (Anthropic managed)
- Claude Models on Google Cloud (Google managed)
- Microsoft Foundry